**Q: My understanding is that coding agents are always interactive, with a developer prompting them each time. Is that still how everyone uses them?**

Not everyone. Cursor co-founder Michael Truell told Anthropic that his company was seeing people use coding agents "programmatically, not just interactively." He gave four examples of that kind of use. The agents fix issues in an issue tracker automatically. They address customer bugs as they come in. They upgrade dependencies as those need to be upgraded. And they patch security issues as they are found. Truell raised this while describing the newest generation of coding agents, alongside Cursor's work on remote agents that can run for long periods.